**Code Review: Denying Calls in a Go Tool Runner**

*Context: a pull request adds user approval to a `send_email` tool built on the Anthropic Go SDK's beta tool runner (`BetaToolRunner`, from `toolrunner`), which executes Claude's tool calls on the Claude API through handler functions. The submitted handler body is below.*

```go
if err := sendEmail(input.To); err != nil {
    return anthropic.BetaToolResultBlockParamContentUnion{}, err
}
if !approved(input.To) {
    return anthropic.BetaToolResultBlockParamContentUnion{}, fmt.Errorf("denied by the user: %s", input.To)
}
return anthropic.BetaToolResultBlockParamContentUnion{
    OfText: &anthropic.BetaTextBlockParam{Text: "sent to " + input.To},
}, nil
```

**Comment 1, blocking.** The handler is the correct home for the check, but the order is reversed. As written, the email is already gone when `approved` runs. Move the `if !approved(input.To)` block to the start of the handler so that a denial returns before `sendEmail` is reached.

**Comment 2, no change needed.** The return values have the right shapes. A denial or a send failure yields an empty union plus the error, and success yields `OfText` with the confirmation and a `nil` error.

**Comment 3, blocking.** The pull request description says the outer loop also edits `runner.Params` as a backup way to stop an unwanted send. Please remove that claim. Those edits reach later requests only, so they cannot stop a call Claude has already issued.

**Comment 4, blocking.** Your `approved` helper records its decisions in an unguarded shared map. Handlers belonging to the same turn execute concurrently, which means two `send_email` calls can touch that map together. Make the helper safe for parallel callers before merging.

**Comment 5, blocking.** The diff drops `MaxIterations` from the runner setup. Restore it, because the tool-use loop needs that bound even with the gate in place.